Answering each custom tool call exactly once in a Claude Managed Agents session takes two pieces of state in the Python event loop: a set of IDs already answered, and a dict of tool calls keyed by `ev.id`. A `session.status_idle` event with stop reason `requires_action` lists waiting IDs in `ev.stop_reason.event_ids`; `end_turn` or a `session.status_terminated` event ends the loop. The tool's `name` and `input` come from the stored events on the beta stream, whose type is `agent.custom_tool_use`.

```python
calls, answered = {}, set()
for ev in stream:
    if ev.type == "session.status_terminated":
        break
    elif ev.type == "agent.custom_tool_use":
        calls[ev.id] = ev
    elif ev.type == "session.status_idle" and ev.stop_reason:
        if ev.stop_reason.type == "end_turn":
            break
        if ev.stop_reason.type == "requires_action":
            for event_id in ev.stop_reason.event_ids:
                if event_id not in answered:
                    call = calls[event_id]  # run call.name with call.input, then send the result
                    answered.add(event_id)
```